**When `bill_to: "self"` is no fallback**

Absorbing the cost of a refused request, by resending it with `bill_to: "self"` in `billing_policy`, is a way to keep serving a customer in Claude Platform OAuth linked billing (beta). It fails if Anthropic has restricted your organization to billing customers only. In that case the charge must land on a customer, through `bill_to: "user_profile"` or through the customer's access token. A Claude API request that does neither is rejected with `403 linked_billing_required`.